**Q: Our project calls an older Claude Opus model on Amazon Bedrock. Is there any help for moving it to a newer one, or is it all manual editing?**

Claude Code can do the migration for you. Give it a `/claude-api` prompt that states the target model, for example:

```text
/claude-api migrate this project to the latest Claude Opus model
```

Two checks are worth making for a project on `bedrock-mantle`, Amazon Bedrock's Messages API endpoint for Claude. First, the new model ID needs the `anthropic.` prefix, as in `anthropic.claude-opus-5-5` for Claude Opus 5.5. Second, Bedrock sets access criteria per model, so confirm in the AWS console, under Amazon Bedrock model access, that your account has the target model enabled.